The `--bare` flag of Claude Code, Anthropic's agentic coding tool, took on new behavior in version 2.1.286. With `--bare`, Claude Code connects only the MCP servers named on the command line, sends the model no system reminders, and starts no background tasks. Timeouts changed as well: a shell command that reaches its timeout under `--bare` now stops instead of moving to the background.